Admin API keys is the page in the Claude for Government organization admin portal for creating and managing the keys that an organization's tools use with two APIs: the Compliance API and the Analytics API. The keys handled on this page are read-only. Organization owners reach it in the same portal where they manage users, seats and settings.